Before letting an assistant near live listings, Marek, who owns a tea shop's online catalogue, asks his developer a direct question: what exactly counts as his sign-off on a proposed change, and who records it?

In the merchant agent of Anthropic's `commerce-agents` repository, every merchant write is staged until a person approves it. The approval mark is host code writing `state.approved_change_ids`, where `state` is the `MerchantSessionState` the host keeps per session. So the developer's own application records Marek's sign-off by writing to that field. The approval gate is one of several; the others are fencing, provenance, guardrails and memory validation. All of them live in the `merchant_agent` and `commerce_common` packages, and `docs/safety.md` lists them. Business rules, authorization and compliance remain the deployment's responsibility.